**Which part of a C# tool tells Claude about its parameters?**

*I've got a JSON schema on paper with one mandatory string, `location`. How is that expressed for the tool runner in the Claude C# SDK?*

You write it out by hand in the `Definition` of your `BetaRunnableTool`, the object that the beta tool runner executes. `Definition` is a `BetaTool` holding `Name`, `Description` and `InputSchema`. Every parameter becomes one entry in `Properties`, a `Dictionary<string, JsonElement>`, whose value you build by passing an anonymous object to `JsonSerializer.SerializeToElement`. The names of mandatory parameters go in `Required`.

```csharp
Definition = new BetaTool
{
    Name = "get_weather",
    Description = "Get the current weather in a given location.",
    InputSchema = new InputSchema
    {
        Properties = new Dictionary<string, JsonElement>
        {
            ["location"] = JsonSerializer.SerializeToElement(new { type = "string" }),
        },
        Required = ["location"],
    },
},
```